A language school's app starts Zoom lessons for its teachers. Elena, its developer, renews a teacher's access only after a request has been refused, and she wonders if the renewal should happen earlier.

The token lifecycle guide in the partner-built Zoom plugin's OAuth skill (Anthropic's knowledge-work-plugins repository) calls waiting for a 401 error to trigger the refresh "Too late!" A Zoom access token lasts 1 hour, and a 401 Unauthorized response means it has already expired or is invalid. The guide recommends refreshing before expiration, with a 5-minute buffer:

```javascript
if (expiresIn < 300000) {
  await refreshToken();
}
```

In the guide's middleware example, `expiresIn` is the stored `token_expiry` minus `Date.now()`, and 300000 milliseconds is 5 minutes. When less than that remains, Elena's app refreshes the token first and then makes its request.